"Any thoughts?" is the weaker way to ask an audience for input after a demo; pointing at a specific topic, as in "What feedback do you have on X?", works better. Whatever stakeholders say should be recorded where they can see it, and the team should promise to act on it or explain why it will not. They should also be told which feedback can be acted on at that stage. These recommendations for stakeholder demos appear in the stakeholder-update skill of Anthropic's product-management plugin.